The forecast spreadsheet for a marathon-training chat app has one formula for input cost: previous messages plus previous answers, with the same token count for every model under consideration. The founder asks whether Claude's past reasoning belongs in that sum.

It depends on the model. Claude models differ in which thinking blocks, the blocks that hold Claude's reasoning, they keep in the context from earlier turns. On the Claude API, a kept block is billed as input at the length of the full thinking. A block that the API strips or drops isn't billed.

Take Claude Opus 5.5 with a 2,000-token prompt, 3,000 tokens of thinking, and a 500-token answer. On the next turn, the 3,000 tokens return as input with the prompt and the answer. That result shouldn't be copied to other models, so the spreadsheet needs a separate row for each.